**`SessionStore` conformance suite (Claude Agent SDK)**

The conformance suite is a set of tests that ships with both the TypeScript and the Python Claude Agent SDK. It validates a custom `SessionStore` adapter, the object that mirrors session transcripts to your own object store, key-value store, or database. The suite asserts the behavioral contract that the two required methods, `append` and `load`, must satisfy, along with the contract for the optional methods. If your adapter doesn't implement a given optional method, the tests for that method skip automatically.